**Q: Users of my live support widget, built on the Claude API, say the wait after pressing send feels long. What is that wait called, and what should I examine?**

You are describing latency, the delay between submitting a prompt to a large language model and receiving the generated output. Lower latency means faster responses, which is crucial for chatbots like yours, for real-time applications, and for other interactive experiences. Several factors can affect it:

- the size of the model
- hardware capabilities
- network conditions
- the complexity of the prompt
- the complexity of the generated response

The last two mean that what you send and what you ask the model to produce are part of the picture, alongside the model, the hardware, and the network.